**Auditing and resetting saved logins from the MCP Inspector CLI**

Two command-line tasks come up with stored OAuth in the MCP Inspector CLI. Seeing which server URLs have saved auth, and where the state file lives, is the job of `--list-stored-auth`, which never opens a connection. Starting authorization from scratch for an HTTP or SSE server is the job of `--relogin`: it revokes and deletes the stored auth before connecting. Add `--no-revoke` to leave the grant unrevoked.

```bash
mcp-inspector --cli --transport http --server-url https://api.example/mcp \
  --relogin --no-revoke --method tools/list
```